`user_id` is the only path parameter of the Claude API's Remove User endpoint. It is a string, and it holds the ID of the User who is to be removed from the organization. The value goes at the end of the URL path:

```
DELETE /v1/organizations/users/{user_id}
```

A User ID looks like `user_01WxYzAbCdEfGhJkMnPqRsTu`.